Adam Ward's Claude Code sales digest at Anthropic follows several content rules drawn from feedback. Contact titles are checked against an event's intended audience, and mismatches are dropped without comment; this came after a seller flagged an engineering VP recommended for a workshop aimed at knowledge workers. An industry gate keeps retail accounts off finance dinner invitations. Brand-new sellers who don't have accounts yet receive a short welcome note instead of a blank message.